The environment variable `ANTHROPIC_LOG` switches on the Claude SDK's own logging, which covers request and response detail and helps when debugging the beta tool runner. Set it to `info`, or choose `debug` for more verbose output:

```bash
# Log at info level
export ANTHROPIC_LOG=info

# Log at debug level for more verbose output
export ANTHROPIC_LOG=debug
```

Three SDKs read the variable: Python, TypeScript and Java. The Go, Ruby, C# and PHP SDKs don't read it.